An app can get users into a Zoom meeting with zero SDK size impact by handing the meeting to the native Zoom app rather than embedding it. Android passes an `Intent.ACTION_VIEW` intent to `startActivity`:

```kotlin
val intent = Intent(Intent.ACTION_VIEW, 
    Uri.parse("zoomus://zoom.us/join?confno=$meetingNumber"))
startActivity(intent)
```

iOS opens the same kind of URL through `UIApplication.shared.open(url)`:

```swift
if let url = URL(string: "zoomus://zoom.us/join?confno=\(meetingNumber)") {
    UIApplication.shared.open(url)
}
```

Users need Zoom installed for this to work, and they get a less integrated experience. The SDK Size Optimization guide in the Zoom plugin for Claude lists this option as Deep Link to Zoom App.